Last week Ben, a line cook, went through his Function lab results with Claude and spent most of the chat on heart health. Today he opens a new conversation about meal ideas and is curious what carries over: his actual lab values, his general worry, both, or neither.

Ben uses the Function integration, the "Function Health" connector that gives Claude Pro, Max, and Ultra users in the United States access to their Function results in Claude. Anthropic designed Claude's memory feature so that Claude does not use sensitive health data in future conversations, while still keeping in mind the user's areas of concern to inform those conversations.

For Ben, this means his interest in heart health can shape the new chat, but memory does not bring last week's sensitive results into it. To discuss the results again, he asks a new question through the connector.